**I'm following an old tutorial that uses `Anthropic::Beta::Sessions::BetaManagedAgentsTextBlock::Type::TEXT`, but I have Ruby SDK v2 installed. What should I write instead?**

That constant was removed in Anthropic's Ruby SDK v2, the first version on Claude API version 2026-10-21. It belonged to a one-member enum for a required field, and nearly all such enums were the `type` of a Managed Agents class under `Anthropic::Beta`. When you build a model instance, `type:` now has a default, so the text alone is enough:

```ruby
Anthropic::Beta::Sessions::BetaManagedAgentsTextBlock.new(text: "Hello Claude!")
```

Anywhere the tutorial compares against a removed constant, use its symbol, here `:text`. If you write the block as a hash rather than an instance, include `type` yourself.